Check three things before configuring anything. Does your organization have access to the feature, knowing that getting it can make irreversible setting changes? If you want your own encryption key, are customer-managed keys turned on for the organization? And do you hold the right role on the Google Cloud project? For Enterprise Frontier Safeguards (beta) on Claude Models on Google Cloud (Anthropic managed), that role is `roles/claude.admin`.